**Our tool registry serializes the `tools` array in a different order each time, and users can edit their last message. Do I need to fix either for Claude Fable 5.1's thinking signatures?**

Neither needs a fix. The Claude API's preserved-thinking check compares a prefix (system prompt, set of tools, earlier messages) against what each `thinking` block's `signature` recorded. Both behaviors are Tier 0, meaning that they leave that prefix unchanged. The same tier covers `cache_control` markers, server-side threshold compaction and context editing, a retry, and a regenerate, rewind, restored checkpoint or branch. Switching models is not a prefix edit either, although a separate model check decides whether the current model can read a block. Leave all of these out of your break report.